Counsel may be acting for the buyer on one deal and for the seller on another. Anthropic's Corporate Counsel Plugin (`corporate-legal`) accommodates either position: the practice profile, its `CLAUDE.md` configuration file, records which side applies to the deal, and the skills shift their posture to match. This two-sided support belongs to the plugin's M&A module, one of its four practice areas.